An answer could be reworded, restructured or longer than its reference and still pass, so long as it carried the same key information and contradicted nothing. One answer about temperature, for example, added detail on what higher and lower values do and was still accepted because its core meaning matched. That was how the judge model, Claude 3.5 Sonnet, graded Generated Answers against Correct Answers in the recorded end-to-end evaluation of the Claude Cookbook's retrieval augmented generation (RAG) guide, dated July 2, 2024.